**Budgeting the worst-case wait for a Claude request in PHP**

To know how long a PHP process may block on a Claude API call that keeps timing out, count every attempt, not just the first. The Claude API PHP SDK retries a timed-out attempt, so the ceiling is timeout × (`maxRetries` + 1) plus backoff. A 10-second timeout with one retry allows 20 seconds before backoff is counted. What ends the wait is an exception, `Anthropic\Core\Exceptions\APIConnectionException`, which code can catch.

```php
use Anthropic\Core\Exceptions\APIConnectionException;

try {
    $message = $client->messages->create(
        model: 'claude-opus-5-6',
        maxTokens: 1024,
        messages: [['role' => 'user', 'content' => 'Hello']],
    );
} catch (APIConnectionException $e) {
    // every attempt timed out
}
```